A connector declared in `.mcp.json` is not necessarily working, and marking it as connected would lead users to believe something is wired up when it is not. For that reason, a declaration alone never earns a ✓ during setup of the Regulatory Counsel Plugin; a successful MCP tool call is required. Connectors that are configured but have not been tested get ⚪ and a one-line how-to for confirming them. These instructions to Claude come from the `cold-start-interview` skill of `regulatory-legal` in anthropics/claude-for-legal.